The Zoom plugin's guide "Contact Center App Lifecycle and Context Switching" lists failure modes to avoid in Zoom Contact Center apps, and two of them concern state and events. One is a single shared draft object used for all engagements. The other is late event subscription, where the app subscribes only after user interaction has already started. The guide's recommended pattern instead stores drafts by `engagementId`.